**Q: Can I run my evals in the same chat where I've been building the Agent Skill? It already has all the context.**

That existing context is the problem. Each eval run should start clean, with no leftover state from previous runs or from developing the skill. A clean start ensures the agent follows only what `SKILL.md`, the skill's instruction file, tells it.

How you get that isolation depends on your environment. Where subagents are supported, as in Claude Code, it comes naturally because each child task starts fresh. Where subagents aren't available, open a separate session for each run, including the baseline runs you compare against.